**`"type": "continue"` in a request that resumes a thread**

`"type": "continue"` is the `thread` setting that resumes a paused turn on a Claude API message thread when Resumable Messages (beta) is enabled. `previous_message_id` identifies the latest paused response, and `resumption` carries the token. The `messages` array is empty. `model` and `max_tokens` are still set, while `system` and `tools` are left out.

```json
{
  "model": "claude-opus-5-6",
  "max_tokens": 32768,
  "messages": [],
  "thread": { "type": "continue", "previous_message_id": "msg_01XFDUDYJgAACzvnptvVoYEL" },
  "resumption": { "type": "enabled", "token": "Er0BCkYIBxgC..." }
}
```

The request needs both beta headers, `message-threads-2026-08-12` and `resumption-2026-10-08`.